**How to Go from an Idea to a Published Post with Typefully and Claude**

These steps follow the capabilities that the Typefully listing on Claude's marketplace describes. Typefully is a social media scheduler for X (Twitter), LinkedIn, Substack, Threads, Bluesky, and Mastodon.

1. **Add the integration.** Open claude.com/marketplace/plugins/typefully, the page titled Typefully - Social Media Scheduler, and choose "Add to Claude."

2. **Connect one time.** The listing says a single connection is enough for Claude to manage all of the social media accounts in your Typefully workspace.

3. **Supply raw material or ask for a fresh draft.** Claude can turn ideas, docs, voice notes, and meeting transcripts into drafts. You can also ask it to draft tweets, threads, and posts, then cross-post them, meaning publish them on each platform.

4. **Check the preview in Typefully.** Every draft lands there with what the listing calls a realistic preview of exactly how it will look live. This is the point at which you review and polish the text.

5. **Decide on timing.** Ask Claude to schedule the post at your best times, or to publish it right away. Immediate publication has a condition attached: according to the listing, "Nothing goes live immediately unless you explicitly confirm it."

6. **Look further ahead.** When you have several posts in mind, ask Claude to plan the week ahead on your content calendar.